**Q: I'm new to the anthropics/healthcare repo and found a skill called `verify` tucked inside the contracts folder. What is it for?**

It is a set of instructions that tells Claude how to test changes to the contracts engine end-to-end. The file lives at `plugins/healthcare/skills/contracts/.claude/skills/verify/SKILL.md`. The contracts engine is the local MCP (Model Context Protocol) server behind the healthcare plugin's Contract Reasoning skill, which answers questions across a corpus of contracts with verified citations. The `verify` skill has Claude drive that engine's runtime surface, the stdio MCP server, to confirm that a change works. Its scope is two directories of the healthcare plugin: `skills/contracts/` and `servers/documents/`, where the server's code lives.